**Q: Merger coming up, lots of leases. Can CREparser tell me which landlords have to sign off?**

CREparser Lease Abstraction has a feature for this, which its Claude marketplace listing calls a consent sweep. A consent sweep runs across a portfolio of leases and identifies which ones need the landlord's consent for a given kind of event. The listing names three such events: an asset sale, a merger and a change of control. Along with the leases that require consent, the sweep gives the clauses that decide the question, so you can read the wording that makes consent necessary. Among the connector's listed tools are `consent_validate` and `consent_show`.